Dreams, which curate agent memory in Claude Managed Agents, come with access and retention conditions. The feature is a research preview on the Claude API, and access is requested at https://claude.com/form/claude-managed-agents. It uses two beta headers, `managed-agents-2026-04-01` and `dreaming-2026-04-21`. Dreams are not eligible for zero data retention (ZDR), with an exception for self-hosted Managed Agents under Legacy ZDR. Because sessions are stateful resources, their transcripts persist until deleted.